A demand generation manager has just launched an enrollment for about 900 people and wants to know straight away how many made it in. The Common Room plugin's contact-actions skill tells Claude how to find out without missing anyone.

Claude reads `commonroom_list_action_logs` with the `runId`, the run's identifier. A run can hold up to 1,000 contacts, so Claude follows `nextCursor` from one page of the log to the next and stops only when `hasMore` is false. Timing matters too: outcomes arrive after the run has started. If most of her contacts still show as pending, the skill has Claude say that directly and offer to check again.